Halfway through a long planning conversation with Claude, a game designer edits one of the settings in her script's request and sends the next turn. The turn is rejected, though the new message itself is ordinary.

Her script uses a Thread in the Claude Messages API, a conversation continued from one response to the next, and some fields must stay the same across a Thread's turns. When such a field differs from the value stored with the Thread, the API returns HTTP 400 with the error code `thread_fingerprint_mismatch`. The error message names each field that differs.

If the edit was an accident, she sends the stored values again. If she wants the new values, she replays the full conversation with the field below, which is the way to change them:

```
thread: {"type": "create"}
```